An AI-native engineering summit built around Claude Opus 4.5 accompanied the start of Claude use at World Wide Technology (WWT), a global technology solutions provider. Anthropic's case study dates that start to February 2026 and names engineers as the first group to take Claude up. Their expectations of AI-assisted development had already been changed by Claude Opus 4.5 when the company began.